**Worked Example: Keyword Work on One App with the AppFollow AI Toolkit**

An analyst who uses Claude with the AppFollow AI Toolkit plugin wants two things for one app: a short list of what to work on, and a record of how keyword ranks move afterward.

For the first goal, the analyst runs the audit command for ASO, or app store optimization.

```
/aso-audit
```

Before the first paid call, the command states the credit cost. The audit is read-only. It returns eight scored checks per market and up to three dated priorities.

For the second goal, the analyst's notes refer to a command called `/aso-analysis`. That command was renamed to `/keyword-tracking`, and the `/aso-analysis` alias will be removed in a later release, so the analyst switches to the current name.

```
/keyword-tracking
```

The first run is a full review. The `keyword-tracking` skill uses it to set a baseline of where the tracked keywords rank.

A week later the analyst runs a check-in. A check-in consists of two keyword-list reads, and the skill compares the results against its own tracking log to report what moved. The analyst decides that one keyword no longer matters and that another should be followed, and uses `/keyword-tracking` to remove the first from the tracked keywords and add the second. Further weekly check-ins continue in the same way.